Near-instantaneous routing of support tickets is possible with LLM implementations, such as a router built on Claude, and many best-in-class support systems aim for it. Those systems often assign tickets in less than 5 minutes on average. Speed at this stage is worth pursuing because faster assignment generally means issues are resolved sooner and customers are more satisfied. The metric that records how quickly a submitted ticket gets assigned is named time-to-assignment.